**When a new connection supersedes the old one**

A customer has been linked to your app for a while, approves again, and now the earlier connection is gone, replaced by a fresh one. In Claude Platform's Linked billing beta, where a connection ties the customer's Claude organization to your user profile for them, one cause of this is a wider scope. It happens when your app, having linked the customer with `billing:attribution`, later asks the same customer for a refresh token by adding `offline_access`.